**My manager looked at our Claude eval report, saw accuracy jump in `v2`, and asked what caused it. The report didn't say. How do I get an explanation in there next time?**

Write a `change.md` in the variant's directory. In the claude-api skill's eval report, that file records what was changed in a non-baseline variant and why, and it supplies the rationale shown in the Harness Changes panel. Without it, a reader gets what your manager got: a metric that moved and no account of the cause.

Describe the edit and the reasoning behind it, and keep the first non-heading line short, because it becomes the variant's one-line description. Add the file for every `v<N>` variant. The report builder won't raise an error when it's missing.